**`isDxtEnabled`, `isDxtSignatureRequired`, `isDxtDirectoryEnabled`: removed key names**

Claude Desktop v2.37337.1 (2026-10-13) removed these three managed-configuration key names as a breaking change. A profile still using one had it treated as an unrecognized key, so its setting stopped applying and no deprecation notice appeared. As a result, unsigned extensions loaded and, on standard deployments, extensions were allowed and the extension directory showed. Admins were told to set the replacements to the same values:

| Former | Replacement |
|---|---|
| `isDxtEnabled` | `isDesktopExtensionEnabled` |
| `isDxtSignatureRequired` | `isDesktopExtensionSignatureRequired` |
| `isDxtDirectoryEnabled` | `isDesktopExtensionDirectoryEnabled` |